A startup's only developer sees her onboarding agent stop and assumes the underlying process crashed. She starts digging into why it exited, skimming past the long sentence in the error.

That sentence is the useful part. When the Claude Code CLI reports an error result before exiting, both the Python and TypeScript Claude Agent SDKs replace the process-exit error with this message:

```
Claude Code returned an error result: <the CLI's own error report>
```

The text after the colon is the CLI's report of what went wrong, so debugging starts there rather than with the exit itself. Without such a report, a nonzero exit shows the plain process-exit error: `Command failed with exit code 1 (exit code: 1)` in Python, or `Claude Code process exited with code N` in TypeScript.